# Graders that check a Claude Code plugin eval without a judge

The `claude plugin eval` command (Claude Code v2.1.269 or later) runs a plugin against test cases and scores each run with graders, which are pass/fail checks on what Claude produced. Every grader declares a `type`, and six values exist: `regex`, `tool_used`, `tool_order`, `file_exists`, `llm` and `baseline`. The first three look at text and tool calls.

**Matching text.** A `regex` grader searches its `target` for `pattern`, a JavaScript regular expression, and passes when it finds a match. The `match` option changes the test: `not_contains` demands that the pattern be absent, and `"count:N"` demands exactly N matches. Inline `(?i)` isn't supported, so a case-insensitive search needs `flags: i`.

**Counting calls.** A `tool_used` grader counts calls to `tool`. When the optional `input_match` regex is set, only calls whose JSON-encoded input matches it are counted. The grader passes when the count lies between `min` and `max`, which default to 1 and unlimited. Proving that a tool was never called takes both `min: 0` and `max: 0`.

**Checking sequence.** A `tool_order` grader has `before` and `after`, and each is either a tool name or `{ tool, input_match }`. Both tools must have been called, and the first matching `before` call must come earlier than the first matching `after` call.

This file, `graders/search-first.md`, passes when Claude's first `Grep` call precedes its first `Read` call that mentions `config`:

```markdown
---
type: tool_order
before: Grep
after: { tool: Read, input_match: "config" }
---
```

A run that never calls `Grep` fails this grader, because both tools have to appear.